A developer working on a code-review assistant has an agent defined and wants to begin a conversation with it from a shell, keeping a handle she can reuse in later commands. In Claude Managed Agents that conversation is a session, and starting one takes an agent ID and an environment ID.

Against her self-hosted Docker Compose server, the `ant` CLI finds both IDs, creates the session and stores its ID:

```bash
AGENT_ID=$(ant beta:agents list --format raw \
  --transform 'data.#(name=="Quickstart agent").id' --raw-output)
ENVIRONMENT_ID=$(ant beta:environments list --format raw \
  --transform 'data.#(name=="compose-sandbox").id' --raw-output)
SESSION_ID=$(ant beta:sessions create --agent "$AGENT_ID" \
  --environment-id "$ENVIRONMENT_ID" --transform id --raw-output)
```

The two flags differ in form: `--agent` for the agent, `--environment-id` for the environment. With `--transform id --raw-output`, the new session's ID lands in `SESSION_ID`, which she can pass to `ant beta:sessions connect`.